A `PreToolUse` hook in the TypeScript Agent SDK returns its event-specific answer in `hookSpecificOutput` with `hookEventName: "PreToolUse"`. Four optional fields are available there. `permissionDecision` takes `"allow"`, `"deny"`, `"ask"` or `"defer"`. `permissionDecisionReason` is a string. `updatedInput` is a `Record<string, unknown>`, and `additionalContext` is a string. This return value denies the call and gives a reason:

```typescript
const output: SyncHookJSONOutput = {
  hookSpecificOutput: {
    hookEventName: "PreToolUse",
    permissionDecision: "deny",
    permissionDecisionReason: "...",
  },
};
```